**Drawing from one Claude Code mod across terminal, Desktop and VS Code**

A mod meant to show its interface in the Claude Code terminal, Desktop app and VS Code extension alike can rely on a specific group of render sites (places a `ui.render` hook draws). The group covers panes, the band above the prompt, Claude's question dialog, the spinner, transcript messages and tool calls. By name, those are `Pane`, `AbovePrompt`, `AskUserQuestion`, `Spinner`, `UserMessage` and `AssistantMessage`, plus `ToolUse`, `ToolResult` and `ToolGroup`. Where a site outside this group is raised needs checking one site at a time.